**I'm pretty new to all this. I can see that the SignWell plugin for Claude handles documents and templates, but does it have anything for files too?**

It has two file tools, named `file_store` and `file_validate_text_tags`. SignWell's plugin in the Claude marketplace on claude.com is a Model Context Protocol (MCP) server, and its listing says that it orchestrates SignWell's e-signature workflows: creating, sending, tracking and managing documents and templates. Of the 14 tools it lists, these two are the only ones whose names start with `file_`. The other 12 are split evenly between the `document_` group, which includes `document_create`, and the `template_` group, which includes `template_create`.